For dynamic workflows (beta) in self-hosted Claude Managed Agents, `scheduler.max_concurrent_turns` is the setting that the concurrency figure of 128 depends on. When the setting has its default value, a server runs up to 128 workflow agents at once, meaning agents started by a script that another agent wrote. The figure is stated for each server, and it is stated only for the default value, so check the setting before you rely on 128 in a capacity plan.